The logs of a biotech firm's session browser show a puzzling pattern when it fetches cloud-run sessions: a 429, a one-second pause, another 429, and headers reporting plenty of requests left.

```http
HTTP/1.1 429 Too Many Requests
retry-after: 1
```

This is how the second request budget on the remote session endpoints of Anthropic's Compliance API behaves. Its `retry-after` is always `1`, which is a minimum wait and not the moment the budget resets. Any `anthropic-ratelimit-*` headers on the same response describe the shared limit (600 requests per minute per parent organization) rather than this second budget, so they give no reset time for it either.

The browser should wait at least that second and retry with its pagination cursor unchanged. If the 429 comes back, it should back off exponentially instead of retrying every second.